Fifty screenshots add somewhere around 50,000 to 90,000 input tokens to a conversation, at roughly 1,000–1,800 each, and the Claude API also limits how many images a request holds and how large it is. A long computer use session has to cut its history down ahead of those limits. Removing older screenshots, called pruning, suits models without preserved thinking. Where a model has preserved thinking, pruning invalidates the thinking that came later, so the feature to use is on-demand compaction, currently in beta.